`idle` with `requires_action` is a session state in Claude Managed Agents (beta) in which a `user.message` returns 400. It can arise after a `user.interrupt`, since a tool call from one of a dynamic workflow run's threads might still be waiting on the client. The client should answer every waiting call and only then send its message, whether that message asks the agent to stop its runs or to continue them. Async tools are the exception: with them, the message is usually accepted.